**Q: I changed how a hand-written helper builds its request in anthropic-sdk-typescript. My impression is that the auto-generated tests won't really cover that. True?**

True. The repository's `CLAUDE.md` contributor guide says the generated tests for API methods only check shapes against the mock server, so a behavior test for hand-written code goes in a hand-written file.

The guide also describes the test you need. A behavior change comes with a test that fails before the change and passes after it. Behavior is tested through the public API with HTTP mocked. Because your code shapes a request, the test should assert on the wire request itself, meaning its method, path, headers and body.